**Why a model ignores the default effort level in the same file**

If a Claude Code model runs at a different level than the `effortLevel` default in a settings file, a per-model saved level in that same file may explain it, because the saved level is used instead. Such levels live under `modelSettings`. They get there when someone runs `/effort` with `low`, `medium`, `high` or `xhigh` in an interactive session on their own machine, which records the level for the active model. Versions before v2.1.251 had `/effort` write `effortLevel` itself.